Two policy files sit side by side in the repository of an elevator-maintenance scheduling tool, and a new hire wants to make them match by giving both the same `Resource` line. On Claude Platform on AWS these AWS IAM policies differ on purpose. The first is the feature lockdown, designed for workspaces handling Zero Data Retention (ZDR) data: a `Deny` on `CreateBatchInference` and `CreateFile`, bound to one workspace ARN. It grants nothing, so it needs a companion Allow policy such as `AnthropicInferenceAccess`. The second is for provisioning automation: an `Allow` on `CreateWorkspace`, `GetWorkspace`, `ListWorkspaces`, `UpdateWorkspace` and `ArchiveWorkspace`, with no inference permissions. Its scope is `Resource: "*"` because `CreateWorkspace` and `ListWorkspaces` are account-scoped, and a workspace ARN has no effect on them. The new hire should leave both lines unchanged.